**Some requests in a bulk job fail while the rest succeed**

Felix maintains an invoicing app's Claude integration. He reused his normal request builder for an overnight bulk job, and every request that was flagged to be charged to the end customer came back failed, while the others completed.

The cause is `billing_policy`, the parameter that declares which organization is billed. The Message Batches API (beta endpoint `POST /v1/messages/batches`) does not currently support billing the customer behind a user profile. A request in a batch that sets `"bill_to": "user_profile"` gets an `errored` result with an `invalid_request_error`. Nobody is billed for it, and the batch's other requests run as usual. To rerun the failed items in a batch, Felix omits `billing_policy` from `params` or sends the following, which bills his own organization as usual:

```json
{"billing_policy": {"type": "billing_policy", "bill_to": "self"}}
```